**`focus`, `closeOnEscape` and `holdToasts` accept only `true`**

`focus`, `closeOnEscape` and `holdToasts` are optional fields of `$.ui.open`, the JavaScript call that opens a pane from a Claude Code mod. Each accepts `true` and nothing else. Passing `false` throws an error such as `ui.open: focus is true or left out`. To leave one off, omit it, and to set one conditionally, add the field only when the condition holds. This call requests keyboard focus only when `items` has entries:

```javascript
const pane = { id: 'hello-tabs', title: 'Hello tabs' }
await $.ui.open(items.length > 0 ? { ...pane, focus: true } : pane)
```